**PowerShell tool: invisible characters U+FEFF and U+180E**

The PowerShell tool in Claude Code refuses any command that contains U+FEFF (byte order mark) or U+180E (Mongolian vowel separator), and the command is not run. Its error offers three fixes: remove the character, keep the text that needs it in a file that the command reads, or write the character as an expression inside a double-quoted string. The two expressions are:

```powershell
"$([char]0xFEFF)"
"$([char]0x180E)"
```